**What the research lead does not delegate**

Checking findings and writing the final synthesis remain the lead's jobs in a Claude Managed Agents (beta) research session that pairs a `claude-opus-5-6` lead with a `claude-haiku-5-5` worker. Routine reading goes to the worker. Occasionally a sub-analysis demands everything the lead can do, and the lead's prompt reserves self-copies for that case. A copy has the same model, system prompt and tools but cannot delegate further. It is available through the `self` entry in the lead's `multiagent` roster, shown here in Python:

```python
"subagents": {"type": "enabled", "predefined_agents": [worker.id, {"type": "self"}]}
```